`hooks/hooks.json` in the sample `code-quality` plugin (plugin-dev's plugin-structure skill, anthropics/claude-plugins-official) is keyed by hook event name, here `PreToolUse` and `Stop`. Each event holds an array of entries, and each entry has a `matcher` and a `hooks` array. A hook has a `type`, its `prompt` or `command`, and a `timeout`. The `Stop` part shows the shape:

```json
{
  "Stop": [
    {
      "matcher": ".*",
      "hooks": [
        {
          "type": "command",
          "command": "bash ${CLAUDE_PLUGIN_ROOT}/hooks/scripts/validate-commit.sh",
          "timeout": 45
        }
      ]
    }
  ]
}
```